An editor has seen summaries squeezed into half-sentences with piles of numbers in brackets, and lists that collapse into one unreadable line on screen. He asks how a trial forecast is supposed to be tightened without that result.

The condense_part prompt of the Clinical Trial Forecast skill, in Anthropic's repository anthropics/life-sciences, sets the rule in its fourth cutting step. Claude is to compress prose into bullets of one full sentence each, 18 to 30 words long, keeping numbers with their conditions and citations. It must never compress sentences into fragments or parenthetical number stacks.

Layout is specified as well. Every list item goes on its own line, with a blank line before the list. The prompt gives the reason: an inline " - item - item" run does not render.